# How an MCP App server links a tool to an interface

MCP Apps combine two primitives of the Model Context Protocol: tools and resources. The server of an MCP App has two jobs, one for each primitive. It registers a tool that carries the `_meta.ui.resourceUri` field, and it registers a resource handler that serves the bundled HTML of the interface. The URI stored in the tool's metadata is what connects the two registrations.

That URI uses the `ui://` scheme. A host, meaning the application that calls the tool and displays the interface, reads the scheme as a sign that the resource belongs to an MCP App. Everything after the scheme is left to the developer. An address such as `ui://get-time/mcp-app.html` follows no required path structure, so you can organize the path in whatever way suits your app.

In TypeScript, the package `@modelcontextprotocol/ext-apps` supplies helpers for both ends of the app. Server code imports `registerAppTool`, `registerAppResource` and `RESOURCE_MIME_TYPE` from `@modelcontextprotocol/ext-apps/server`. UI code uses the `App` class, which handles communication from the interface to the host.

The following registration adds a tool that reports the server's clock, with `server` being an `McpServer` instance:

```typescript
import { registerAppTool } from "@modelcontextprotocol/ext-apps/server";

const resourceUri = "ui://get-time/mcp-app.html";

registerAppTool(
  server,
  "get-time",
  {
    title: "Get Time",
    description: "Returns the current server time.",
    _meta: { ui: { resourceUri } },
  },
  async () => {
    const time = new Date().toISOString();
    return {
      content: [{ type: "text", text: time }],
    };
  },
);
```

A call to `get-time` from the host sets off a short sequence. The UI is fetched and rendered, and the tool result, in this case a text item holding an ISO timestamp, is passed to the UI once it arrives.